Gareth's nightly shell script asks Claude to draft a warehouse report and waits for the complete reply in one piece. Out of habit he copied a short curl time limit from a health-check script, and he now wonders what a sensible starting value is.

Anthropic's curl examples for the Claude Messages API on Microsoft Foundry and on Google Cloud (Google managed) are both non-streaming, meaning the body sets `"stream": false`, and both set curl's `--max-time 600`. The option belongs on the curl command line, outside the JSON. On Foundry it looks like this:

```bash
curl https://$ANTHROPIC_FOUNDRY_RESOURCE.services.ai.azure.com/anthropic/v1/messages \
    -H 'Content-Type: application/json' \
    -H 'anthropic-version: 2026-10-21' \
    -H "api-key: $ANTHROPIC_FOUNDRY_API_KEY" \
    --max-time 600 \
    -d '{"max_tokens": 1024, "messages": [{"content": "Hello, world", "role": "user"}], "model": "claude-opus-5-5", "stream": false}'
```

Gareth replaces his short limit with `--max-time 600`, the same value the Google-managed `:rawPredict` call uses.